# How to check the Sentry autofix agent after an update

The Sentry autofix quickstart (`managed-agents/sentry-autofix` in the `anthropics/claude-quickstarts` repository) uses Claude Managed Agents, which are agents Anthropic runs with server-side sessions and sandboxed tools, to turn a new Sentry error into a pull request. A webhook starts each session, so no person is watching it. Publishing a new agent version therefore calls for a manual check afterward.

**1. Know what gets published.** The definitions of the agent, its environment and its vault (the Anthropic store that holds the Sentry tokens) live in `agents/issue-fixer/`. The `ant` CLI's `ant apply` command keeps them in sync. The script `agents/setup.sh` also runs `ant apply`, and follows it with `npm run sentry-login` when the vault holds no Sentry credential.

**2. Open the Managed Agents Console once `ant apply` has published a new agent version.** The quickstart's README asks for two confirmations:

- The five Sentry MCP tools are still enabled with **always allow**.
- The rest of Sentry's tools remain disabled.

The enabled set is limited to the tools that read, plus Seer, Sentry's root cause analysis. With the others off, the agent can't resolve or reassign issues itself.

**3. Recognize the symptom of a missed check.** Under the `always_ask` permission, a tool call waits for someone to approve it. If a tool's permission drifts to `always_ask`, the session parks, since nobody is present to give an answer, and no pull request opens. The README lists this under its known limitations.